An investment banking analyst attaches her team's buyout workbook, which has far more tabs than her small deal needs, and wonders whether a fresh, simpler layout would come back instead. Under the lbo-model skill in Anthropic's anthropics/financial-services repository, it should not. The skill, which completes LBO (Leveraged Buyout) models in Excel, tells Claude to check for an attached template file before anything else.

When a file such as `LBO_Model.xlsx` is provided, Claude is to copy it, use its structure exactly, and populate it with the user's data. The rule holds even if the template seems complex or has more features than needed: Claude adapts the copy to the user's requirements. The skill says never to "build from scratch" when a template is provided, and not to invent a layout.